# Two keys and one endpoint: how encryption follows requests

An organization webhook endpoint (beta, Claude API) is a registered URL that receives events about an organization. Anthropic stores these endpoints in the organization's default workspace, which is why that workspace's encryption setup applies to them. If it uses a customer-managed encryption key, meaning a key held in your own key management service (KMS), that key protects `name`, `description`, and the signing secret. It does not cover the remaining fields, such as `url`.

Encryption with your key is triggered by particular Admin API requests:

| Request | `name` and `description` | Signing secret |
| --- | --- | --- |
| `POST /v1/organizations/webhooks` (create) | Encrypted | Encrypted |
| `POST /v1/organizations/webhooks/{webhook_endpoint_id}` (any update) | Encrypted | Not affected |
| `POST /v1/organizations/webhooks/{webhook_endpoint_id}/regenerate_signing_secret` | Not affected | Encrypted |

Note the word "any": an update that changes only `state` or `url` still encrypts `name` and `description` with your key.

An endpoint created before your key took effect can therefore be split between two keys. Each of its values stays under Anthropic's key until one of these requests reaches it, and no field reveals which key currently protects a value. Bringing everything under your key takes two requests, an update and a secret replacement. The old secret stops working the moment it is replaced, so update your receiver right away.

Moving values under your key ties the endpoint to that key. Deliveries and requests that need the key fail while Anthropic can't use it. Deleting it in your KMS makes those failures permanent and leaves the organization unable to create another organization webhook endpoint.